`explanation` is the text to read when a verdict from the Claude Managed Agents (beta) grader needs a reason. The grader scores an agent's artifact against the rubric of an outcome, and it reports each finished pass in a `span.outcome_evaluation_end` event that holds this field next to `result`:

```json
{
  "result": "satisfied",
  "explanation": "All 12 criteria met: revenue projections use 5 years of historical data, ..."
}
```

The earlier `span.outcome_evaluation_ongoing` heartbeat is no substitute. It carries `outcome_id`, but the grader's reasoning is opaque and none of it is exposed there.